A fitness instructor's class app, built on the Zoom Video SDK, sends the day's workout plan to everyone when the session begins. Members who arrive ten minutes late complain that their screens show nothing, and the app's developer is looking for a bug.

The behavior is expected. The plan travels over the command channel, which exchanges custom messages between participants in a session. The Linux guide in the Zoom plugin from Anthropic's knowledge-work-plugins repository notes: "Commands are not persisted - late joiners won't receive previous commands." A broadcast is not stored for anyone who joins afterward. If a latecomer needs the plan, the app has to send it again once that person is in the session, for example with a targeted call:

```cpp
m_cmdChannel->sendCommand(user, command.c_str());
```